**Questions and Answers: Card and Battlecard Tools in the Klue Connector**

*What is the Klue connector?*

It is a connector that the Claude marketplace lists for access to competitive intelligence, win-loss data and deal support. Its listing says that users who connect Klue to Claude get instant answers with citations, based on trusted competitive intelligence and win-loss data.

*Which tools work with cards?*

Four tools extract, create, update and delete cards: `klue-cards_extract_cards`, `klue-cards_create_card`, `klue-cards_update_card` and `klue-cards_delete_cards`. Two more tools with the same prefix, `klue-cards_search` and `klue-cards_fetch`, complete the group.

*Do battlecards have their own tools?*

They do. The connector offers the same four operations for battlecards through `klue-cards_extract_battlecards`, `klue-cards_create_battlecard`, `klue-cards_update_battlecard` and `klue-cards_delete_battlecards`. These tools use the `klue-cards` prefix too, which brings the number of tools with that prefix to ten.

*Is there a pattern in the names?*

For both cards and battlecards, the extract and delete tools use a plural noun, while the create and update tools use a singular one. The pair `klue-cards_create_card` and `klue-cards_delete_cards` shows the difference.

*Can Klue content be changed from Claude?*

According to the listing, PMMs (product marketing managers) can directly update content in Klue via Claude, in addition to analyzing win-loss patterns and competitive signals and researching voice of buyer. The tool list includes create, update and delete tools for cards and battlecards.